Which failures need a human? The operations lead at a car-wash chain wants a text message only when the nightly agent job that orders soap and wax has stopped for good, not when it stumbled once.

The job is a scheduled deployment in Claude Managed Agents (beta header `managed-agents-2026-04-01`), which starts an agent session on a cron schedule. Each failed trigger writes a deployment run record, and its `error.type` settles the question:

| `error.type` | Effect on the schedule |
|---|---|
| `agent_archived_error` (archived subagent) | Paused |
| `environment_archived_error` | Paused |
| `vault_archived_error`, `vault_not_found_error` | Paused |
| `session_creation_rejected_error` (async tools unavailable) | Not paused |
| `session_rate_limited_error` | Tries again at the next occurrence |

The pausing errors deserve the text message, because nothing fires again until someone fixes the cause and unpauses. Other unrecoverable session-creation errors pause the deployment too. Repeated `session_creation_rejected_error` runs need attention as well, though the schedule keeps firing.